**OpenTelemetry attributes added in Claude Code 2.1.117**

Claude Code's OpenTelemetry output gained new fields in version 2.1.117. For slash commands, `user_prompt` events include `command_name` and `command_source`. An `effort` attribute appears on `cost.usage`, `token.usage`, `api_request` and `api_error` when the model supports effort levels. The names of custom and MCP commands are redacted unless this variable is set:

```
OTEL_LOG_TOOL_DETAILS=1
```